Andre, a support engineer, has connected Claude Code on his laptop to his ticket system through an MCP (Model Context Protocol) server. He wants a job in the cloud to summarize new tickets each morning, so he runs `/schedule` and looks for that server. On his older install he saw only "No MCP connectors" and assumed that his configuration was broken.

His configuration was not the cause. MCP servers configured in Claude Code can't be attached to cloud routines, the jobs he was setting up through `/schedule`. Claude Code 2.1.251 (August 28, 2026) improved `/schedule` to explain this limit instead of showing the bare "No MCP connectors" message. The release changed the explanation, not the limit.

Andre stops debugging the server entry and plans the routine without counting on the MCP server that he configured in Claude Code.